**How one Claude Code mod can intercept another mod's calls**

A Claude Code mod's attempt to read a file, start a process, or make a network request may be watched, changed, or refused by a different mod that comes earlier in the chain. This is possible because most calls on the mods API (`$`), including the file, process, and network ones, double as events, and events are what decide when a hook runs. A call to `$.fs.read`, for instance, is the event named `fs.read`.